# Troubleshooting: Claude Tag can't reach a GitHub repository

**Symptom.** In a Claude Tag channel, Claude replies "That environment or repo isn't configured for Claude Code", or reports that GitHub returned a 403.

**Rule out a different error first.** Read the 403 text. If it names a GitHub Actions operation, for example "repository_dispatch is not permitted for this session type.", it is a separate error and tells you nothing about repository access.

**Otherwise, make three checks in this order.**

1. *Is the owning organization connected?* At claude.ai/admin-settings/source-control, the GitHub organization that owns the repository should show **Connected** in the **GitHub** section. A status of **Needs permissions** means the Claude GitHub App installation is still waiting on a GitHub organization owner. **Review permissions** opens the approval on github.com.

2. *Does the repository reach this channel?* In **Organization settings > Claude Tag**, open the channel's page from the **Channels** tab under **Claude's access** and look for the repository in the page's **Claude's access** table. A bundle (a set of repositories and the places where it applies) gives access only in its places, so a repository granted in a bundle that doesn't apply to this channel isn't reachable here.

3. *Was the 403 on a write?* When the failure came on a push, a pull request or a comment, see whether the same table marks the repository **Read-only**. That level lets Claude clone and read but blocks those three actions. To allow writing, return to wherever the repository's level was set and select **Read and write**.